A 12-message email thread copied into a HubSpot activity body is useless, and the owner scrolls past it every time, while a three-sentence summary of what was agreed is actionable. That contrast comes from the gotchas reference of Anthropic's `crm-autopilot` skill, which calls HubSpot activities "signal surfaces for fast scanning, not a transcript archive." When logging an email exchange, Claude is therefore directed by this small-business plugin skill to write briefly and to state what was decided, which figures apply and what happens next.